**To work on my documents in Claude Cowork, I upload them and then download the result, right?**

No, Claude Cowork has no upload or download step for local files. It can access your local folders, reading and writing files where they already are on your computer. When you give Cowork a folder, the output is saved next to the inputs, so a summary built from a folder of reports ends up alongside those reports. Local folder access is something that only Cowork can do, and Claude Chat does not have it. Changing a file outside your working folder counts as consequential, so Claude asks for your approval first.